Ruben manages IT for a family-run travel business whose website sits on Hostinger. Before connecting a plugin to the hosting account, he wants to know whether anyone has checked who is behind it.

The Claude marketplace listing for Hostinger Connector answers this in its "Developer tier" field, which shows Verified. Verified plugins come from developers whose identity Anthropic has verified, so the label tells Ruben that Anthropic has confirmed the identity of this plugin's developer. Hostinger Connector is the plugin that lets users deploy, manage and monitor Hostinger services directly from Claude Code, by connecting Claude to Hostinger's remote MCP server. Ruben can see the tier for himself on the listing page at https://claude.com/marketplace/plugins/hostinger-connector.